# How to run a long migration in a Claude Code cloud session from Claude Desktop

Large refactors, test suites, migrations, and similar long jobs suit a cloud session. By default a cloud session runs on Anthropic-managed infrastructure, and it carries on after you close the app or shut down your computer.

1. Open the **Code** tab in Claude Desktop and begin a new session.
2. In the environment selector, which sets where Claude runs, pick an environment listed under **Cloud**.
3. Choose the repositories. A cloud session can work with several. On the current layout, the choice is in the row under the prompt box once a cloud environment is selected. On the earlier layout, it sits above the prompt box, and the **+** beside the selected repository adds another.
4. Describe the migration and send the message.
5. Come back whenever you like to see progress or to point Claude in a different direction. Desktop is not the only place to watch: claude.ai/code and the Claude mobile app also let you monitor cloud sessions.

Some efforts are too big for a single session. When one body of work calls for many cloud sessions, use a project. In a project you hold one conversation, and Claude starts the sessions and keeps track of them for you.